People tap on Amara's Reddit ad for her online pottery course, yet few of them sign up. She suspects that the page they reach on their phones is the problem, either because it says something different from the ad or because enrolling takes too much effort.

Amara can examine this with reddit-ads-landing-page, a skill included in the Reddit Ads Optimizer – Automations.app plugin for Claude. The plugin's marketplace listing gives the skill's job as: "Review mobile ad destinations, promise match and conversion friction."

Each item lines up with one of her worries. The mobile ad destination is the page her visitors reach on their phones. Her doubt about the page saying something different from the ad is a question of promise match, and the effort of enrolling is conversion friction. The skill is among the plugin's nine read-only skills, available once she adds the plugin to Claude.